**Question: Stop button for a multiagent session. One event or one per thread?**

One event. In Claude Managed Agents (beta), a `user.interrupt` that carries no `session_thread_id` interrupts every thread in the session that hasn't been archived: the primary thread and the subagents' threads alike. With the Python SDK:

```python
client.beta.sessions.events.send(
    session.id,
    events=[{"type": "user.interrupt"}],
)
```

That breadth suits a stop-everything button, but it means the bare form can't serve as a pause for the primary thread alone. Check one condition before relying on it: if the agent has dynamic workflows turned on, open workflow runs and their threads follow their own interrupt rules, separate from those for ordinary subagent threads.